**Worked example: a session in Claude Code's Concise output style**

A developer finds Claude Code's responses longer than she wants. Her session is in the Default style, where no output style is selected, no style instructions are added, and Claude works from the standard system prompt for software engineering. She switches to Concise, one of the built-in output styles (session-wide instructions for role, tone and format). On Claude Code v2.1.269 or later she runs:

```text
/output-style concise
```

**A simple question.** She asks which file defines the login route. Concise calls for one to three sentences on a question like this, with the answer in the first one.

**A refactor.** She asks Claude to split a long function. The response opens by stating what happened and has no lead-in, no step-by-step narration and no closing recap. The work itself isn't cut down: Claude does the engineering as thoroughly as it would in Default. Like Proactive, Explanatory and Learning, Concise keeps the standard software engineering instructions and adds its own.

**A failing test.** One test breaks, and its output appears complete. Concise doesn't trim what she needs in order to act safely, which covers error reports, failing test output, security warnings, and confirmations for destructive actions.

**A follow-up.** She asks Claude to explain the failure in detail and gets a full-length answer, because an explanation or extra detail that she requests is also exempt from the shortening.

To return, she picks `default`, which `/output-style` lists with the other styles and which is selected the same way.